**Code review: moving a file cleanup command from the direct Claude API to Microsoft Foundry**

The original script deletes a file through the direct Claude API, and it is correct for that platform:

```bash
curl https://api.anthropic.com/v1/files/$FILE_ID \
    -X DELETE \
    -H 'anthropic-version: 2026-10-21' \
    -H "Authorization: Bearer $ANTHROPIC_API_KEY"
```

The proposed change swaps the host for the Foundry host and leaves everything else alone.

**Comment 1: what can stay.** Delete File looks alike on the direct API, Claude Platform on AWS, Google Cloud (Anthropic managed) and Microsoft Foundry in three respects: the `-X DELETE` method, the `/v1/files/$FILE_ID` ending and the `anthropic-version: 2026-10-21` header. Keep those. The platforms differ in base URL and authentication, and both need attention here.

**Comment 2: the path is incomplete.** The Foundry URL is built from the resource name and carries an `/anthropic` prefix ahead of `/v1/files`.

**Comment 3: the key header differs.** The Foundry form sends its key in `api-key`, where the direct API uses `Authorization: Bearer`. The revised command is:

```bash
curl https://$ANTHROPIC_FOUNDRY_RESOURCE.services.ai.azure.com/anthropic/v1/files/$FILE_ID \
    -X DELETE \
    -H 'anthropic-version: 2026-10-21' \
    -H "api-key: $ANTHROPIC_FOUNDRY_API_KEY"
```

**Comment 4: failures go unchecked.** The script never looks at the result. The Delete File endpoint lists four specific error codes, each with HTTP status 400: `organization_on_hold`, `cmek_key_network_blocked`, `cmek_key_disabled` and `claude_code_key_creator_not_member`. The general HTTP errors that apply to any method are possible too. Please check the status before the script reports the file as deleted.